**My parser for the Compliance API Activity Feed expects every telemetry destination URL to look alike. Some records have long URLs and some are just a host. Which format should I code for?**

Code for both. On December 16, 2026, two activity types in Anthropic's Compliance API Activity Feed changed: `platform_telemetry_destination_created` and `platform_telemetry_destination_updated`. From then on they recorded only the scheme, the host, and any port of each destination URL, for example `https://collector.example.com`. Activities recorded before the change were left as they were and keep the whole URL. A feed that spans that date can therefore mix the two forms, and newer records won't give you anything beyond scheme, host, and port.